**Q: We keep getting bitten when translated text overflows our buttons. Does the design-handoff skill treat that as an edge case? What else does it list?**

Yes, it does. The `design-handoff` skill in the design plugin of Anthropic's anthropics/knowledge-work-plugins repository includes "International text (longer strings)" among the edge cases that a developer handoff should cover. Three others sit beside it: minimum and maximum content, slow connections, and missing data. Edge cases form one of the five areas the skill says a handoff should include, alongside visual specifications, interaction specifications, content specifications and accessibility.